Non-current assets, in the balance sheet template of the initiating-coverage skill, begin with three rows for property, plant and equipment (PP&E): gross PP&E, accumulated depreciation shown as a negative in parentheses, and net PP&E. Intangible assets, goodwill and other non-current assets follow. The block closes with a Total Non-Current row, after which the template gives TOTAL ASSETS. This layout is in Step 6 of Task 2 (Financial Modeling); the skill sits in the equity-research plugin of Anthropic's anthropics/financial-services GitHub repository.